**Worked example: an API key connector on a Claude Max plan**

Priya has an individual Max plan and wants Claude to use her inventory service, whose provider hosts a remote MCP (Model Context Protocol) server. The provider documents the URL `https://example.com/mcp`, a key sent in the Authorization header with the prefix "Basic," and a tenant ID header. The same steps apply on a Pro plan.

From the connectors page she clicks "+ Add", then "Add custom connector." She enters the full URL, keeping the `/mcp` path as documented, and clicks "Continue." Claude fills in a name, which she checks because it is the one shown in the connectors list. She confirms that the Sign-in method reads "API key" and pastes her key. For the tenant ID she clicks "Add extra header" under Other options. Then she clicks "Add."

Afterward she realizes that she chose "Authorization: Bearer" under Send as. That option adds "Bearer" automatically, which is not the prefix her server wants. The right choice for "Basic" is "Authorization (no prefix)," with the prefix typed in as part of the value.

To fix a custom connector, she has to remove it and add it again. She goes to her connectors, finds the "Connectors" section, selects the connector, opens its three-dot menu, selects "Remove," and follows the prompts. On the second pass she repeats the same URL and tenant ID header, selects "Authorization (no prefix)," includes "Basic" with the key, and clicks "Add."